# Questions and answers: keeping an MCP server listed in an Anthropic Directory

**Does approval last indefinitely?**
No. Under the Anthropic Software Directory Policy, Anthropic reviews Software (MCP servers, Skill folders, plugins, apps, and other software, containers or data) both initially and on an ongoing basis. It may require a developer to address compliance issues, and Software remains listed only by staying compliant, including with later changes to the requirements.

**Which changes need to be reported?**
Notify Anthropic of material changes to functionality, tool or capability descriptions, data practices or connected endpoints. A material change may be subject to re-review.

**What upkeep is expected?**
Developers maintain their Software and address issues within reasonable timeframes. They must also agree to the Software Directory Terms and follow Anthropic's published design guidelines that apply to Software.

**My remote server uses SSE. Is that acceptable?**
For now it is, but SSE will be deprecated in the future. Remote MCP servers should support the Streamable HTTP transport.

**I am adding sign-in to my remote server. What is required?**
When a remote MCP server connects to a remote service and needs authentication, it has to use secure OAuth 2.0, with certificates from recognized authorities.

**Can a local server ship old packages?**
Local MCP servers must be built with reasonably current versions of all dependencies, and packages in `node_modules` count.

**Responses have grown long and failures return a generic message. Does that matter?**
Both matter. MCP servers must be frugal with tokens, so a tool call's usage should roughly fit the complexity or impact of the task, and users should be able to exclude unnecessary text when possible. Errors need graceful handling and helpful feedback in place of generic messages.